Claude's Messages API and Managed Agents both support prompt caching, which lets the API resume from a prefix of an earlier prompt, but they switch it on differently. A Messages API caller opts in with `cache_control`, placed either at the top level of the request or on individual content blocks. Managed Agents, where prompt caching is in beta, has it always on.

This Python request opts in at the top level:

```python
client = anthropic.Anthropic()

response = client.messages.create(
    model="claude-opus-5-6",
    max_tokens=1024,
    cache_control={"type": "ephemeral"},
    system="You are an assistant that explains chess openings.",
    messages=[{"role": "user", "content": "Explain the Sicilian Defense."}],
)
```